**Q: Runner log shows a `[runner:warn]` with `did not build the certificate file`. Meaning?**

Your Claude Code self-hosted runner (v2.1.283 or later) has `GIT_SSL_CAINFO` set and uses Anthropic-managed git, where Anthropic serves the session's git. It normally combines the host's system CA bundle and your certificates into a per-session certificate file, and this time it couldn't. Git then uses your `GIT_SSL_CAINFO` file as it is for Anthropic-managed git.

The same line gives the reason, so fix what it names. The build needs a system bundle at `/etc/ssl/certs/ca-certificates.crt` or `/etc/pki/tls/certs/ca-bundle.crt`, and a file of PEM `CERTIFICATE` blocks, at most 1 MiB, that the runner's user can read. Self-hosted environments are in public beta on Team and Enterprise plans.